**Q: My agent's create response shows `"multiagent": null`. What would I gain by filling that in?**

That field is how an agent in Claude Managed Agents (beta, header `managed-agents-2026-04-01`) involves other agents. Setting `multiagent` (`Multiagent` in the C# and Go SDKs) lets the agent hand work to other agents, either as subagents or in dynamic workflows, and it can optionally let the agent consult an advisor model. The field is optional, which is why it reads `null` when you leave it unset. One default deserves attention: with the `multiagent_20261001` type, dynamic workflows are on unless you disable them, so turn them off explicitly if you don't want them. Keep in mind that some agent setup works differently on Amazon Bedrock.